After a load test finishes, a developer pulls minute-level token counts and sees zeros for the final stretch of the run. Those zeros don't prove that no requests were made. Usage normally takes up to roughly half an hour to be reported once a request completes, sometimes more, so intervals that closed within that window may hold partial data or none yet. The reporting delay is expected behavior of the legacy Usage and Cost API, which serves Claude Console organizations on Claude Platform.